Priya manages tooling for a mid-sized logistics company. Every Monday she asks three colleagues which add-ons are in the group her dispatch team uses with Claude Tag, then types their answers into a spreadsheet. The answers rarely agree.

The Claude API can answer her question directly. In Claude Tag, a Bundle holds Plugins, and the Get Bundle Plugins method returns the identifiers of the Plugins that one Bundle holds. It is a beta organization endpoint, called with a GET request:

```
GET /v1/organizations/claude_tag/bundles/{bundle_id}/plugins
```

Priya replaces `{bundle_id}` with the identifier of the dispatch team's Bundle and reads the `plugin_ids` array in the response. A short script that makes this request can fill the spreadsheet in place of the Monday messages.